**Opening a user's image as a file with no permission prompt**

Claude can open an image as a file without a permission prompt when the user has pasted or attached it in Claude Code. What makes this possible is the location where such images get saved, and the behavior extends to Desktop and VS Code as well. The release that brought this improvement to pasted and attached images was Claude Code 2.1.275.